# Troubleshooting unexpected results from Claude Code Elicitation hooks

Elicitation hooks respond to an MCP server's mid-task request for user input, in place of the dialog that Claude Code shows by default. These entries cover cases where the outcome differs from what the hook author intended.

**The hook returned `accept`, but the server received `decline`.** Look for a top-level `"decision": "block"` in the same output, since a block overrides the `action` beside it and is delivered as an ordinary `decline`. Then look for a second hook matching the same MCP server. Among hooks that match one request, a decline beats an `accept` or a `cancel`.

**`"decision": "block"` has no effect.** Check the installed version. Claude Code ignored a top-level `decision` from `Elicitation` hooks, and from `ElicitationResult` hooks, starting in v2.1.105, and the fix arrived in v2.1.284.

**Every request is declined, even forms.** This happens when the following URL-filtering script runs without `jq` installed:

```bash
#!/bin/bash
MODE=$(jq -er '.mode // ""') || exit 2

if [ "$MODE" = "url" ]; then
  exit 2
fi
```

With `jq` present, the script declines only URL-mode requests and input it can't read. Form requests go to the dialog, as do requests with no `mode`, because the missing value turns into an empty string. Without `jq`, the first command fails and `exit 2` declines whatever arrived. Installing `jq` resolves it.

**A `systemMessage` never shows up, or `continue` does nothing.** This is expected behavior. Claude Code discards `systemMessage`, `continue`, and `reason` from an Elicitation hook's JSON output for `accept`, `decline`, and `cancel` alike.